**We build a fresh JSON schema for nearly every structured outputs call. Could that alone get us rate limited on the Claude API?**

It could. The Claude API compiles the JSON output schemas used with structured outputs, and your organization has a share of the time available for that work. Once the share is used up, you get HTTP 429 with the error code `schema_compilation_rate_limit_exceeded`.

You have two ways to respond: retry later, or send fewer different schemas. Given your design, the second deserves attention, for example by reusing a small set of schemas across calls. A related failure is a 529, which can mean that the API can't compile your schema right now; retry later in that case.